Because a motion to quash is legal work that depends on analysis specific to the jurisdiction, it falls outside what a subpoena triage in Anthropic's claude-for-legal repository will do. A user who triages a subpoena can see the motion raised as an option, but the motion itself is not made. This limit is one of the items that the litigation-legal plugin's subpoena-triage skill lists under its heading "What this skill does not do".